**`OTEL_METRICS_EXPORTER=prometheus` in Claude Code**

`OTEL_METRICS_EXPORTER=prometheus`, together with `CLAUDE_CODE_ENABLE_TELEMETRY=1`, exposes Claude Code metrics for Prometheus to scrape at `http://localhost:9464/metrics`.

```bash
export CLAUDE_CODE_ENABLE_TELEMETRY=1
export OTEL_METRICS_EXPORTER=prometheus
```

Self-hosted environments have an exception. There the session binds port 9464 only when the runner is at its default capacity of one. With a higher capacity, session counters and gauges are re-exposed by the runner on its own `/metrics` endpoint instead.